The federation issuer in Claude Workload Identity Federation (WIF) is the registered OIDC issuer of a workload's tokens, and for Kubernetes its identity varies with the setup. AWS EKS, Google Cloud GKE and Azure AKS each have an issuer URL managed by the provider. Where the cluster runs SPIRE, the SPIRE OIDC Discovery Provider is the issuer in place of the cluster API server. For every other distribution, and for managed providers outside those three, register the issuer URL that the cluster itself reports.